**Code review: reading a Messages API response when Claude thinks**

A pull request adds this call to Claude Opus 5.6 through the Anthropic Python SDK, where `client` is `anthropic.Anthropic()` and `prompt` describes a bug:

```python
response = client.messages.create(
    model="claude-opus-5-6",
    max_tokens=300,
    thinking={"type": "adaptive"},
    messages=[{"role": "user", "content": prompt}],
)
print(response.content[0].text)
```

**What is right.** Passing `thinking={"type": "adaptive"}` is the way to get a response with thinking, the feature that lets Claude reason through a problem before it writes an answer.

**Comment 1: the answer is not always at index 0.** Claude returns its thinking in `thinking` content blocks, and those come ahead of the answer. The code assumes that the first block holds the answer, which fails whenever a thinking block leads. Check each block's `type` instead.

**Comment 2: `max_tokens` was sized for the answer alone.** The author picked 300 because the expected reply is short. Thinking counts toward `max_tokens` too, so the limit must leave space for the reasoning and the reply together.

**Comment 3: the follow-up plan needs to change.** The pull request description proposes logging Claude's raw reasoning from the thinking blocks later. A thinking block contains either a summary or no text at all. The raw thinking never appears there.

The revised version addresses the first two comments:

```python
response = client.messages.create(
    model="claude-opus-5-6",
    max_tokens=16000,
    thinking={"type": "adaptive"},
    messages=[{"role": "user", "content": prompt}],
)

for block in response.content:
    if block.type == "text":
        print(block.text)
```

This loop prints the answer whether or not a thinking block precedes it.